Rehearsing a demo of a board-game rules checker, a hobbyist developer is tired of clicking "OK" each time the agent pauses for permission.

A short loop on Claude Managed Agents (beta) can approve everything. It watches for `session.status_idle`. When `stop_reason.type` is `requires_action`, it allows each waiting call listed in `stop_reason.event_ids`, and it exits on `end_turn`. In Python:

```python
with client.beta.sessions.events.stream(session.id) as stream:
    for event in stream:
        if event.type == "session.status_idle" and (stop_reason := event.stop_reason):
            match stop_reason.type:
                case "requires_action":
                    for event_id in stop_reason.event_ids:
                        client.beta.sessions.events.send(
                            session.id,
                            events=[
                                {
                                    "type": "user.tool_confirmation",
                                    "tool_use_id": event_id,
                                    "result": "allow",
                                },
                            ],
                        )
                case "end_turn":
                    break
```

Use it only in a session that has no custom tools and doesn't run in a self-hosted sandbox. Because it acts after the session goes idle, it can also leave calls waiting when workflow runs are open or the session has async tools.